**Q: So I'm all set up with gcloud and want to tweak my Claude agent from the terminal through Google Cloud. Do I need to dig up an Anthropic API key for that?**

The Google Cloud (Anthropic managed) form of the request doesn't use one. Update Agent, the Claude Managed Agents beta call that modifies an existing agent, authenticates there with a Google application-default access token:

```bash
-H "Authorization: Bearer $(gcloud auth application-default print-access-token)"
```

The `$(...)` runs the `gcloud` command and places the token it prints into the header. The header name and the `Bearer` scheme are the same as on the direct Claude API, where the line reads `Authorization: Bearer $ANTHROPIC_API_KEY`. What differs is the credential: a Google token for `claude.googleapis.com`, an Anthropic key for `api.anthropic.com`.